The finance controller at a small publisher, Hal, will approve a Slack trial of Claude only if he knows when money goes in and where the caps are set.

For Claude Tag, Claude working in Slack channels, channel work bills to the organization's usage balance, and funding follows a fixed order. The organization buys usage credits during setup; organizations that don't see that step set the monthly limit at launch instead. Next comes launch. After that, a limit on the pilot channel is set from the Usage page, along with the organization spend limit if it wasn't set at launch.

Hal should note that these limits live on the Usage page, not on the Claude Tag settings page. On a Team plan, Claude Tag won't answer in channels until the usage balance is funded.